`customer-advocacy` is the Kowalah plugin's skill for teams that need case studies, references and reviews. Kowalah is listed in the Claude marketplace for marketing team leaders. The skill helps run, improve or set up how a team finds happy customers, asks them at the right moment, gets their approval and produces the story.